New to an operations team, Luis is asked to script the Slack-related entries in the company's Claude organization from Go. He searches the client for something like `client.Slack` and finds nothing.

In the Anthropic Go SDK these calls sit in a beta namespace, `client.Beta.Organization.ClaudeTag`. It includes three services whose endpoints are all under /v1/organizations/claude_tag/:

- `ClaudeTag.SlackChannels` uses /v1/organizations/claude_tag/slack_channels.
- `ClaudeTag.SlackWorkspaces` uses /v1/organizations/claude_tag/slack_workspaces.
- `ClaudeTag.Bundles` uses /v1/organizations/claude_tag/bundles.

To see what exists, Luis can start with a listing call:

```go
page, err := client.Beta.Organization.ClaudeTag.SlackChannels.List(
	ctx, anthropic.BetaOrganizationClaudeTagSlackChannelListParams{},
)
```

The params types follow the same naming, each starting with `anthropic.BetaOrganizationClaudeTag`, and the response types start with `anthropic.BetaClaudeTag`. `SlackWorkspaces` and `Bundles` each have a `List` method of their own as well.